`display_color` and `tags` are two optional arguments of the `anthropic_workspace` resource in the Anthropic Terraform provider. `display_color` takes a hex color code that represents the Workspace in the Anthropic Console. `tags` is a Map of String holding user-defined key-value pairs, and its keys may not begin with `anthropic`. The provider's reference page shows both with sample values:

```terraform
resource "anthropic_workspace" "example_workspace" {
  name          = "Workspace Name"
  display_color = "#6C5BB9"
  tags = {
    env  = "prod"
    team = "platform"
  }
}
```